**`ccr_agent_proxy_provisioning_link_submitted`**

The `ccr_agent_proxy_provisioning_link_submitted` activity in the Compliance API (`GET /v1/compliance/activities`) records that a teammate submitted a credential via an agent proxy provisioning link, a one-time link an owner generates for a Claude Code agent proxy profile. Submission creates two things: the credential and a disabled rule. The credential takes traffic only after an organization owner enables it. This activity covers the link-mediated lifecycle, and the credential itself additionally emits `ccr_agent_proxy_credential_created`.